The `stats` operation takes an environment ID and describes the work queue of that Claude Managed Agents (beta) self-hosted environment. A Python call looks like this:

```python
client = anthropic.Anthropic()
stats = client.beta.environments.work.stats(environment_id)
```

Its CLI counterpart is `ant beta:environments:work stats`. The result has `type` set to `"work_queue_stats"` and carries `depth`, `pending`, `oldest_queued_at` and `workers_polling`. The call authenticates with the API key, which is scoped to the organization. Keep it off the worker host, where the agent's tool calls would be exposed to that key.